An agency builds hotel concierge bots for clients who each pick a different cloud. Its lead developer added a flat 10 percent to every quote for US-only inference and now wants to check whether that rule holds wherever Claude runs.

It holds on some platforms only. The 1.1x data residency multiplier, charged for US-only inference on Claude 4.6 and later models through `inference_geo: "us"`, applies on the first-party Claude API, Claude Platform on AWS and Claude Models on Google Cloud (Anthropic managed). On Claude in Microsoft Foundry, it applies to deployments of the US Data Zone Standard type.

Amazon Bedrock and Claude Models on Google Cloud (Google managed) are partner-operated and have independent regional pricing, so quotes for those clients come from the partners' own price lists. Each of AWS and Google Cloud has one offering in each group, so the exact offering name matters.